**Blocks in `admin_connector_request_resolved`**

`admin_connector_request_resolved`, the Activity Feed event for decisions on connector requests in Claude Enterprise, doesn't say whether a block was set or removed. A block is an organization's bar on requests for a connector. Setting one records `decision` as `dismissed`. Removing one on its own records `approved` with a `resolved_count` of `0`. Current blocks are readable from the beta Connectors API at `GET /v1/organizations/connector_request_blocks`.